`case "agent.message":` is where a TypeScript event loop prints the agent's output in Claude Managed Agents (beta). The handler walks through `event.content` and writes each block whose `type` is `"text"`. It belongs in your own loop even when the session tool runner (`client.beta.sessions.events.toolRunner`) executes your custom tools, because the runner does not show messages.

```typescript
case "agent.message":
  for (const block of event.content) {
    if (block.type === "text") process.stdout.write(block.text);
  }
  break;
```